**Five wrong assumptions about shutting down a compromised MCP tunnel in Claude Enterprise**

**"Archiving can be reversed later."** It is permanent, and the connectors must be added again with new URLs. An Owner (Owner or Primary Owner) archives in **Organization settings > Tunnels** by selecting **Archive** in the tunnel's three-dot menu. That closes the tunnel's connections, and the Owner then tells the engineer who runs the tunnel stack.

**"Archiving takes care of the tokens."** Revoking is a separate step. The Owner sets **Status** to **All** on the **Tunnels** page, opens the archived tunnel, and revokes each entry under **Setup tokens** and **Connect tokens**. A failed revoke is reported to the engineer. The step is skipped for a tunnel whose banner said "This is a beta tunnel."

**"Pulling the plug first is safest."** Stopping the stack before the archive could leave an attacker's tunnel client as the only one connected. The engineer stops it as soon as the tunnel is archived, and the commands cut open calls.

**"One Docker Compose log command captures everything."** This command, run in the install's deployment directory, covers one project:

```bash
(umask 077; docker compose logs --timestamps > ~/tunnel-logs.txt)
```

When `docker compose ls -a` shows other projects from that directory, repeat it for each one with `-p <name>` before `logs` and a different file name.

**"One `down` stops every Docker Compose project."** After the archive, run the first line in the deployment directory, then the second for each other project from it:

```bash
docker compose down -t 0
docker compose -p <name> down -t 0
```